Hannah administers Claude for a 300-person publisher on an Enterprise plan. To change login services she has to cut the automatic account sync, and she is exporting the member list into a spreadsheet in case that removes everyone.

The provisioning mode "Invite only" addresses this worry. In a Claude or Claude Console organization, setting it stops SCIM, the sync through which an identity provider manages accounts, from automatically managing users. The users remain in the organization but are no longer subject to SCIM events.

During an identity provider switch in an organization that already has single sign-on (SSO), Hannah sets the mode approximately one hour after disabling SCIM pushes from the current provider. The setting is under Global SSO Configuration on the "Identity and access" page, and she applies it on all connected Claude or Console organizations before deleting the SCIM directory.